A preview comes first and the action follows only once the user approves it. That is the order in which one Claude marketplace plugin handles every post and every change to a user's connected accounts, according to its listing. The plugin described as working this way is Hermoso Social Scheduler, which publishes and schedules a user's own posts.